The user profile ID goes on every request that a platform makes for an end customer under Enterprise Frontier Safeguards (EFS, beta) on Claude models on Google Cloud (Google managed). A platform is a company serving Claude to its own customers, and each of those end customers has a separate user profile in the platform's Anthropic organization. Their requests all travel through the platform's Google Cloud project with EFS on. The per-customer ID is what allows an issue with one end customer to be isolated from the others.